**Restoring access after a mismatched secret**

Mei supports a university research office whose staff query BigQuery from Claude Desktop on third-party inference. She maintains several OAuth clients in Google Cloud and pasted the wrong client's secret into the server's entry. Sign-ins now fail, with `invalid_client` in `main.log` on users' devices.

The repair takes three steps:

1. In the Google Cloud Console, she opens **APIs & Services → Credentials** and adds a new secret to the client named in the entry's **Client ID**.
2. She updates **Client secret** in the server's entry, which sits under **Managed MCP servers** on the **Connectors** page of the Enterprise Admin Console.
3. Users sign in to the server again on the **Plugins** page in Claude Desktop.

Mei tells staff about the third step, since it falls to them. The same procedure applies when a secret was deleted in Google Cloud.